`/ip-legal:invention-intake`, a skill in the ip-legal plugin of Anthropic's claude-for-legal repository, gives Claude a fixed way to handle borderline subject-matter eligibility questions. Any such case gets a 🟡, the verdict meaning "flagged — needs further look," together with the note "§ 101 — route to specialist for Alice/Mayo analysis." The skill's stated reason is that a non-specialist should not call a close § 101 question.